CourtListener is the public research connector in Anthropic's Claude for Legal: it provides federal dockets and opinions, takes an optional API key, and serves `legal-clinic`, `ip-legal`, `litigation-legal` and `law-student`. Three other research connectors each need a customer subscription. Trellis supplies state court dockets and motions to `litigation-legal`. Descrybe offers case law research and summarization to `legal-clinic`, `ip-legal` and `law-student`. Solve Intelligence covers patent drafting and prosecution for `corporate-legal` and `ip-legal`.